One package can handle Claude Messages API calls, Claude Managed Agents, and much of the Admin API from the same codebase. That package is the Anthropic client SDK for the project's language. Two limits apply: only most of the Admin API is covered, not all of it, and the Rust client carries beta status. Besides Rust, the supported languages are Ruby, PHP, Java, Go, C#, TypeScript, and Python.